# Briefing: GitLab's Claude for Work pilot results

**Company.** Anthropic's Claude Enterprise case study on GitLab lists it as a medium-sized software company in North America and describes it as the leading AI-powered DevSecOps platform. DevSecOps refers to combining software development, security and operations.

**Product and purpose.** GitLab adopted Claude for Work, which the case study also discusses as the Claude Enterprise plan, for its own staff. The company had three aims: to help teams create high-quality content, to gain deeper data insights and to accelerate sales cycles.

**Measured results.** Two figures came out of the initial pilot program, in which GitLab incorporated Claude into key workflows:

- Among the GitLab team members surveyed, 98% reported being satisfied or very satisfied with Claude for Work.
- Productivity gains across teams were 25–50%.

The 98% figure describes the people who were surveyed, and it combines two answers, satisfied and very satisfied. Both numbers belong to the initial pilot.

**Results given without numbers.** Anthropic's case study names three further pilot outcomes:

- GitLab saved significant time on content generation and on responses to RFPs (requests for proposal).
- Collaboration and skill sharing across teams improved.
- Team members became more likely to take on complex tasks.